**I assumed the higher-precedence settings file always wins. So if a higher scope says `disableRemoteControl: false`, Remote Control in Claude Code stays on, right?**

Not for this key, provided you run Claude Code v2.1.339 or later. On those versions, a `true` for `disableRemoteControl` takes effect from whichever scope it comes from, even when a higher scope has `false`. Scopes here are the user, project, local, and managed settings files.

A `false` is therefore not a guarantee. It only means that this particular file isn't turning the feature off, and Remote Control remains available unless some other settings source disables it. If `claude remote-control` is being refused despite your `false`, look through the other settings files for a `true`.